**What does the permission callback receive, and is it the same in Python and TypeScript?**

*I'm porting a Claude Agent SDK approval handler from TypeScript to Python and assumed that the cancellation signal carries over.*

The `canUseTool` callback takes three arguments in both languages:

- `toolName` is the tool that Claude wants to use, such as `"Bash"`, `"Write"` or `"Edit"`.
- `input` holds the parameters that Claude is passing, which vary by tool.
- The third is `options` in TypeScript and `context`, a `ToolPermissionContext`, in Python.

That third argument includes optional `suggestions`, which are proposed `PermissionUpdate` entries to avoid re-prompting, and a cancellation signal. The signal is where the languages differ. In TypeScript, `signal` is an `AbortSignal`. In Python, the signal field is reserved for future use, so your port shouldn't depend on it.